**Running a single MCP tool by hand**

Suppose a Model Context Protocol (MCP) server has a `read_doc_contents` tool and the developer wants to confirm that it can read "deposition.md". In version 2 of the MCP Inspector, the Python MCP SDK's browser-based tester, the developer opens the Tools tab, picks that tool and types "deposition.md" as the `doc_id`. The results are then checked for success and for the output that was expected. The button that triggers the call is labelled Execute Tool.